Rashid compares supplier prices for a restaurant group using an automated browser, and by the end of a run a dozen finished tabs are still open. He wants to know how an individual tab gets shut and what information that action carries.

The browser toolset in the Claude platform's beta Messages API includes a tool named `close_tab` for this. Its input type is `BetaBrowserCloseTabInput`, described as "Close the tab with the given tab_id." The input has a single field:

```
tab_id: string
```

This string names the tab to close. In `double_click` and `file_upload`, two other browser tools, `tab_id` is optional and defaults to the active tab when omitted. For `close_tab` the field is not marked optional, so each call in Rashid's runs names the specific tab being closed.